**`anthropic.session.turn` span (Claude Managed Agents, OpenTelemetry)**

`anthropic.session.turn` is the OpenTelemetry span that represents one agent turn in a Claude Managed Agents session. A span is one step in a trace. Alongside its turn spans, a session has a span for each Sessions API request. When a request such as `sessions.events.send` starts a turn, the turn span is recorded as a child of that request's span. The turn can keep running after the request's server span has ended, so this child may outlast its parent on the timeline.